**Briefing: where Anthropic's Claude Code plugins are developed, listed and contributed**

*Background.* Claude Code plugins are extensions that enhance Claude Code, Anthropic's agentic coding tool, with custom slash commands, specialized agents, hooks and MCP servers. Their shareability across projects and teams is what lets a group keep its tooling and workflows consistent. Two of Anthropic's GitHub repositories are involved in supplying Anthropic's own plugins, and they have different roles.

*Development.* Anthropic develops its plugins in anthropics/claude-plugins-official, found at https://github.com/anthropics/claude-plugins-official.

*Listing.* The anthropics/claude-code repository holds the `claude-code-plugins` marketplace, one of the marketplaces from which plugins can be installed. Anthropic's plugins still appear in it. When one of them is installed through that marketplace, however, it is installed from claude-plugins-official.

*Contributions.* The plugins README in anthropics/claude-code has a short Contributing section, which says that new plugins belong in claude-plugins-official. A person with a new plugin to contribute should therefore take it there rather than to anthropics/claude-code.

*Retirement.* That same README records one retired plugin: "The `claude-opus-4-5-migration` plugin has been retired."

The division of roles can be compared directly:

| Question | Answer |
|---|---|
| Where are Anthropic's plugins developed? | anthropics/claude-plugins-official |
| Which repository holds the `claude-code-plugins` marketplace? | anthropics/claude-code |
| Where does that marketplace install Anthropic's plugins from? | anthropics/claude-plugins-official |
| Where do new plugins belong? | anthropics/claude-plugins-official |